On a new Windows laptop, a veterinary researcher wants her statistics to run locally. The Claude desktop app shows **Code can't run on this computer yet** above the message box.

For Claude Science (in beta, on paid Claude plans), the next step is to select **See how to fix**. The repair depends on the cause and is one of these:

* Reinstall the Claude desktop app.
* Update the operating system.
* On Windows, turn on **Virtual Machine Platform** in **Windows Features**, then restart the computer.

If the third applies to her laptop, the restart is part of the fix. Her work isn't necessarily blocked in the meantime: until she fixes the problem, code runs in the cloud, provided her organization allows that.